**Moving a Grid-wide Claude Tag pairing**

A Grid-wide pairing, which links a Slack Enterprise Grid to one Claude organization, can move to a different organization only after an Owner in the organization holding it disconnects the Grid. Disconnecting is destructive: it deletes Claude-side data for every workspace that the Grid-wide pairing covered. Messages that Claude already posted are not removed and stay in Slack.